**When I tag Claude in Slack, does it act as me, the way Claude Code does?**

That depends on where you tag it. Claude Code acts with your own credentials. Claude Tag, Anthropic's hosted Slack app that starts a session when you tag `@Claude` with a task, picks its credentials by location. Tag it in a Slack channel and it works with service accounts of its own, which an admin provisions; for your own requests there, it can also use the connectors on your claude.ai account once you allow it. Message it in a one-to-one direct message and the session runs on your claude.ai account. So before assuming a task will have your access, check whether you are writing in a channel or in a DM.